**Q: If a user cancels before my code even calls `query()`, so the abort controller has already fired, does the TypeScript Agent SDK still launch Claude Code? And what happens to the process when the SDK rejects a session?**

Version 0.3.349 of the Claude Agent SDK for TypeScript addressed both cases. When `options.abortController` is already aborted, `query()` starts no Claude Code process, and the query fails with the usual `AbortError`. Your existing `AbortError` handling covers it.

For a session that the SDK refuses, as when Claude Code is too old, the release changed it to stop its process at once on macOS and Linux, and to abort `SpawnOptions.signal`.